For two days, a developer has been diffing the prompts of a plant-care reminder bot line by line. They look identical, yet follow-up questions read no cached tokens.

Cache diagnostics can end the hunt. This Claude Messages API feature compares a request with the earlier one whose response `id` you pass as `diagnostics.previous_message_id`. On a turn that passed a real `id`, a `diagnostics` value of `null` paired with low or zero `usage.cache_read_input_tokens` means the two requests match, but no cache entry existed to read. Two explanations remain. The entry had expired before the follow-up arrived, or the prompt is shorter than the minimum cacheable length. For the plant bot, that means checking the gap between a user's messages and the size of its prompt, rather than searching further for edits.